**Six operations for vaults, seven for credentials: a side-by-side comparison**

Claude Managed Agents (beta) exposes two resources for secrets. Vaults are the containers, and credentials are the individual secrets kept inside them. Their operation lists run in parallel, with one extra entry on the credential side.

| Action | On a vault | On a credential |
| --- | --- | --- |
| Create | CreateVault | CreateCredential |
| List | ListVaults | ListCredentials |
| Read one | GetVault | GetCredential |
| Update | UpdateVault | UpdateCredential |
| Delete | DeleteVault | DeleteCredential |
| Archive | ArchiveVault | ArchiveCredential |
| Validate | none | McpOauthValidate |

The vault column has six operations and the credential column has seven. The seventh, McpOauthValidate, exists to validate an MCP OAuth credential that is stored in a vault. A developer invokes it by appending a suffix to the credential's own path and sending a `POST`:

```
POST /v1/vaults/{vault_id}/credentials/{credential_id}/mcp_oauth_validate
```

Delete and Archive occupy separate rows because they are separate operations on both resources. Deletion uses the HTTP `DELETE` method on the resource path with no suffix:

```
DELETE /v1/vaults/{vault_id}
DELETE /v1/vaults/{vault_id}/credentials/{credential_id}
```

The first request is DeleteVault and the second is DeleteCredential. They are the only two of the thirteen operations that use `DELETE`. The two list operations and the two single-resource reads use `GET`, and the remaining seven (two creates, two updates, two archives and the validation call) use `POST`.